**Are sandboxing and signatures required for one-click MCP server installs?**

*My understanding is that SEP-1024 mandates sandboxing for local MCP servers and that this replaces the consent prompt. Correct?*

Both parts are mistaken. In SEP-1024, the Final Model Context Protocol (MCP) proposal created 2025-07-22, the mandatory control for clients with one-click local server installation is the consent dialog shown before any install command runs. Sandboxing and signatures appear as recommended additional security layers on top of that dialog. They are recommended because consent alone leaves risks open: a user may approve a malicious command despite the warning, and an attacker may obfuscate a command so that it looks legitimate. Protocol changes after finalization aren't reflected in SEP-1024, so confirm present-day requirements in the current MCP specification.